**My helper rebuilds `tools` from our own function registry on each request, so Anthropic's code execution entry only goes out on the first one. Problem?**

It breaks resumption. In programmatic tool calling on the Claude API, Claude's code pauses inside a code execution container while your client runs a tool. That paused code can resume only if the code execution tool is still listed on the request that delivers your result. The safe approach is to send the original request's `tools` array unchanged each time. It needs this entry:

```python
{"type": "code_execution_20260120", "name": "code_execution"}
```

It also needs your custom tools with their `allowed_callers` values intact, for example `"allowed_callers": ["code_execution_20260120"]`. Change the helper so it builds the array once and reuses it for every continuation. The feature requires tool version `code_execution_20260120` or later.